A grant-finding tool for small nonprofits hands deadline checks to a helper agent. The helper's own site list names a foundation's website, yet its attempts to open that site are refused. The developer has reread the helper's definition several times and sees nothing wrong.

The helper's definition is only one of the places to look. In a multiagent session on Claude Managed Agents (beta, header `managed-agents-2026-04-01`), all the web domain lists that apply to a thread are enforced together. An agent listed in the `predefined_agents` list of `subagents` is bound by three sets of per-tool lists:

* its own `allowed_domains` (the only hosts reachable) and `blocked_domains` (hosts never reachable)
* the lists of any agent that called it
* the current lists of the agent that the session runs

The developer should compare the `web_fetch` lists in all three sets. `web_search` carries separate lists, checked the same way.